Links from user messages can be fully allowed or fully disabled for Claude Platform's web fetch tool, with no per-tool option. Links from tool results offer finer control: all, none, only named tools, or everything except named tools. In the `url_sources` parameter, `user_input` therefore accepts `"all"` or `"none"`, while `client_tool_results` and `server_tool_results` add `"only"` and `"except"`. Server-side filters refer to `web_search` or `web_fetch`, as in this exclusion of earlier fetch results:

```json
{
  "type": "web_fetch_20260318",
  "name": "web_fetch",
  "url_sources": {
    "server_tool_results": {
      "type": "except",
      "tools": [{ "type": "tool_reference", "name": "web_fetch" }]
    }
  }
}
```